A developer might test an agent with its built-in tools running on their own machine, then start the next session with those tools running in their AWS account. Claude Managed Agents on Amazon Bedrock (beta) permits both locations and lets the developer decide session by session. What is being picked each time is the sandbox, and the built-in tools that run in it are called the agent toolset.